Deleting a client is not among the operations named in the tool list that Nevis, a wealth management platform, publishes for Claude users. Creating, retrieving, updating and listing clients are covered, by `nevis_create_client`, `nevis_get_client`, `nevis_update_client` and `nevis_list_clients` respectively, and `nevis_list_client_summaries` lists client summaries. Those five make up the client tools of the Nevis MCP connector in the Claude marketplace.